A community gardening forum uses Claude to flag spam. The developer's test set holds posts labeled as spam and posts labeled as legitimate, and her script prints one line: the share of cases that passed. Moderators keep asking whether the misses are spam slipping through or real posts being flagged, and the line cannot say.

When an eval dataset for a Claude app has labeled positive and negative cases, grading should not be collapsed to a single pass-rate. Spam flagging is a classification task, and the natural metric family for classification is the confusion matrix, which sorts results by true label against predicted label.

She should treat spam as the positives and legitimate posts as the negatives, then report precision, recall, specificity and false-positive rate separately, keeping overall accuracy beside them.